**My `spawn-runner` hook kicks off a helper with `&` and then exits. Do I need to do anything about that helper's output?**

Yes, redirect it to a file. In Claude Code self-hosted environments (public beta on Team and Enterprise plans), the `spawn-runner` hook is the executable the orchestrator calls to start an on-demand runner. A process the hook leaves in the background writes to the hook's own stdout and stderr unless you point it elsewhere. Choose a file that the user running the hook can create, and put the redirect before any `&`:

```bash
your-background-command >> "$HOME/claude-runner.log" 2>&1 &
```

Replace `your-background-command` with whatever your hook backgrounds. Without the redirect, the orchestrator keeps only up to 64 KB more of the output after it notices the hook has exited, and the writes fail once the orchestrator exits.